**Q: Our Claude Enterprise Analytics API dashboard shows both sessions and conversations rising in List User Activity. I assumed that one going up would push the other down. What's happening?**

Both can rise under the session rule announced November 20, 2026 for Chat and Cowork unified, which starts a session when Claude first successfully runs a Bash command or creates or edits a file on a UTC day. Within `chat_cowork_unified_metrics`, `sessions.distinct_session_count` can be higher, although it can be lower for some users. `chat.distinct_conversation_count` can be higher as well, because a chat counts there on each day that it gets a message. That holds even when the message itself counts in `sessions`. The rule reaches chats gradually.